Mei-Ling maintains the onboarding notes for a mobile games studio. An older note tells new hires to point their terminal assistant at "Vertex", while a newer one mentions reaching Claude through the studio's Google project under a different variable. She wonders whether one note simply replaced the other.

The notes describe two separate Claude Code options. Google Cloud (Google managed) is operated by Google as part of Google Cloud's Agent Platform, formerly called Vertex AI, and is selected by setting `CLAUDE_CODE_USE_VERTEX`. Google Cloud (Anthropic managed) reaches the Anthropic-operated Claude API through your Google Cloud project and is selected by setting `CLAUDE_CODE_USE_ANTHROPIC_GOOGLE_CLOUD`. Mei-Ling needs to confirm which offering the studio uses and document the matching variable. Feature availability differs between the two: Claude Code GitHub Actions, for instance, works on the Google managed offering but not on the Anthropic managed one.